SEP-1046, the Model Context Protocol (MCP) proposal created on 2025-07-23, made a practical prediction about the two options in its OAuth client credentials flow. It expected that implementers needing to ship machine-to-machine authorization as soon as possible would most likely use client secrets, which were widely supported. It described the JWT Assertion pattern of RFC 7523 as the longer-term direction, since the JWT contents and JWKS URI discovery were not yet specified. SEP-1046 is Final, and the current MCP specification holds today's requirements.